**Q: What are the Admin API routes for finding a person in Claude Enterprise, changing their role, or taking them out of the org?**

Four member endpoints cover those tasks:

```
GET    /v1/organizations/users
GET    /v1/organizations/users/{user_id}
POST   /v1/organizations/users/{user_id}
DELETE /v1/organizations/users/{user_id}
```

The first lists the organization's members or looks one up by email address. The other three act on a single member: `GET` reads the member, `POST` changes their role, and `DELETE` removes them.

For Claude Enterprise (claude.ai), the reads need an Enterprise Admin API key with `read:members`, and the writes need `write:members`. The API can assign only the `user` and `managed` roles, and `managed` also requires `write:rbac_groups`. Members who hold `owner`, `membership_admin` or `primary_owner` cannot be modified or removed through this API.